**Adaptive thinking and fast mode: C# release dates**

Adaptive thinking reached C# developers on 2026-02-05, when version 12.4.0 of the Anthropic C# SDK shipped it with Claude Opus 4.6. Fast mode came a week later, on 2026-02-12, and version 12.5.0 enabled it specifically for `claude-opus-4-6`. Further models followed on 2026-02-17 and 2026-04-07: version 12.6.0 brought `claude-sonnet-4-6`, while version 12.12.0 brought `claude-mythos-preview`.